**Q: A colleague told me Anthropic's enterprise-search plugin sorts questions into seven categories before searching. Did she get the number right?**

She did. The plugin's search-strategy skill, in the anthropics/knowledge-work-plugins repository, classifies the user's question into one of seven query types and uses that type to choose a search strategy. Each type comes with an example question:

| Query type | Example |
|---|---|
| Decision | "What did we decide about X?" |
| Status | "What's the status of Project Y?" |
| Document | "Where's the spec for Z?" |
| Person | "Who's working on X?" |
| Factual | "What's our policy on X?" |
| Temporal | "When did X happen?" |
| Exploratory | "What do we know about X?" |

Classifying the question is the first step in the skill's query decomposition.